Farm cooperatives subscribe to a crop-planning assistant and pay for their own Claude usage. Its developer renews credentials on a schedule and figures that, as long as the renewals continue, a cooperative stays connected forever.

Linked billing in Claude Platform OAuth (a Beta Service) runs two separate clocks. The customer's access token, which is sent with Claude requests, lasts at most 1 hour. Before it expires, the back end sends the customer's refresh token to the token endpoint and receives a new pair of tokens.

The second clock doesn't reset. A refresh token lasts at most 1 year counted from the code exchange, the step that returned the tokens when the cooperative was linked, and refreshing never pushes that date back. The developer should track that deadline for each cooperative and link it again before the refresh token expires.